**Pinterest revenue numbers vs. my analytics. Which skill in Pinterest Ads Optimizer - Automations.app compares them?**

Use pinterest-ads-attribution. According to the plugin's listing in the Claude marketplace, this skill reconciles Pinterest Ads conversion and revenue reporting with one of two outside references: GA4 or aggregate order data. That means the comparison can be made against GA4 figures or against order totals, and it covers conversions as well as revenue. Like the other skills in Pinterest Ads Optimizer - Automations.app, which has 12 in total, pinterest-ads-attribution is described as read-only.